**Do I have to opt in to classifier refusals on the Claude API? And is it different if I use Managed Agents?**

There is no opt-in. Classifier refusals, where a safety check on the request or response declines it, are always on in both the Messages API and Managed Agents for the models that support them. What differs on the Claude API is status: available for the Messages API, beta for Managed Agents.

They also show up differently. A Messages API refusal is an HTTP 200 response with `stop_reason: "refusal"`. In Managed Agents, a refusal ends the agent's turn and the session goes idle. Treat that turn as refused when the idle event's `stop_reason` or `stop_details` has the type `refusal`.